Phased Sequence is section 3 of the Modernization Brief written by the `modernize-brief` command of the code-modernization plugin. It has 3–6 phases. A cross-stack rewrite is ordered by strangler fig, which puts the lowest risk and fewest dependencies first. An uplift (a same-stack version bump) is ordered build-graph leaf-first, with libraries ahead of the apps that use them. The phases are drawn as a Mermaid `flowchart LR` of sequence and dependencies and never as a `gantt`, because a gantt encodes durations that the plan deliberately does not claim.